An audit trail of all data sources is the first of four stated reasons for announcing each data lookup during a prior authorization review. The other three are showing how thorough the review is, making decision-making transparent, and highlighting MCP capabilities to the user. Together they explain why Claude is asked to display notifications around MCP connector and WebFetch calls in Intake & Assessment, which is Subskill 1 of Anthropic's Prior Authorization Review skill in the anthropics/healthcare GitHub repository.